The founder of a two-person startup doesn't want to launch a long paid test only to learn halfway through that her key or model name was wrong.

The support-desk runbook in the GitHub repository anthropics/single-agent-loop-kit puts two small paid calls ahead of the full run over the example's nineteen eval tasks. They run under the variant name `probe`, one light task and one heavy one:

```bash
python3 evals/run_eval.py --variant probe --only t08
python3 evals/run_eval.py --variant probe --only t09
```

Task `t08` is the light one and `t09` is the heavy one. Together they prove that the credential and the model work, and they give the first real token counts. She runs them from `single-agent-loop-kit/examples/support-desk` after setting `ANTHROPIC_API_KEY` and `KIT_MODEL`.